**The executor's validation duty in the browser use tool**

Your executor, meaning the application code that runs Claude's browser calls, is where inputs to the browser use tool (`browser_toolset_20260801`) get checked. Each member has input bounds and output conventions, and these are communicated to Claude, but the Claude API does not enforce them. The executor therefore has two jobs: validate every incoming `input` before acting on it, and apply the member's output conventions when building the result. Confirming that a coordinate lies within your viewport is one such check.